**HTTP 409 when renaming a federation issuer**

An HTTP 409 from the Claude API while renaming a federation issuer (an external OIDC identity provider the organization trusts) signals a duplicate: the slug is already taken within that organization. Slugs such as `github-actions` are built from lowercase letters, digits and hyphens, and can be as short as 1 character or as long as 255. The new slug is supplied to Update Federation Issuer, `POST /v1/organizations/federation_issuers/{federation_issuer_id}`, in the optional body parameter `name`.